**Deciding whether to offload a subtask to a cheaper model**

Compare two sizes before moving a subtask out of a Claude API agent loop: the tool results the subtask will produce and the prompt the parent already has cached. Offloading pays off when the first is large relative to the second, because the offloaded loop starts on a new prefix and cannot read the parent's cache. In return, it is a separate call with its own model string, so a less expensive model can do the work. This offloaded loop is a subagent.